**Q: My team uses chat, Cowork, and Claude Code. Which of those end up in the per-project spend numbers, and do we need particular versions?**

With project tags, a beta on Claude Enterprise plans that reports spend by the codes on a project, all three can be reported by project, though two need setup:

- **Chat in a project:** yes.
- **The unified chat and Cowork experience in a project:** yes.
- **The new version of projects (beta):** yes, with limits.
- **Cowork tasks on your computer:** yes, after updating to Claude Desktop 3.6556.1 or later and picking one project for the task.
- **Claude Code in the terminal or on desktop:** yes, after you set the project for Claude Code. That requires Claude Code 2.1.305 or later, or Claude Desktop 3.6556.1 or later.